A contractor building a quoting tool for roofing crews keeps a text file of snippets that he wrote by trial and error while experimenting with Claude. Half of them no longer make sense to him. What he wants is sample code that he can reproduce on his own machine and then adapt for the quoting tool.

The Claude Cookbook matches that need. It is Anthropic's collection of replicable code samples and implementations for Claude, and it is one of the learning resources for Claude Platform. The Cookbook is served from the platform's own domain:

```
https://platform.claude.com/cookbook
```

"Replicable" is the part that matters to him: the samples are meant to be reproduced. He can go to that address, look for an implementation close to what he is attempting, and work from it instead of from his snippet file.